**What precedes a user's message to Claude**

The message a person types is placed after the standing instructions, so Claude has other material in view besides the request itself. Anthropic's system prompt is there, along with any global instructions the user wrote and, when memory is on, the notes Claude has taken. Files from a folder can join them, as can the instructions of a skill that has been triggered. All of these, together with the message, are what can be included in Claude's context window.